**Changing the 24-hour relaunch default on proxied Claude Desktop devices**

Suppose a relaunch window of 24 hours doesn't suit a fleet of Claude Desktop devices that use the Enterprise Admin Console and carry a managed profile with nothing but network proxy keys. Editing the value in the console has no effect on them. The managed profile, which is the macOS configuration profile, Windows registry policy, or Linux `/etc/claude-desktop/managed-settings.json` file on the device, can hold a different value. Two keys must be added there together: `relaunchEnforcementHours` and `configRecheckIntervalMinutes`.